Moving day estimates at a removals company come from single Messages API requests, while a longer route-and-crew planning job runs as Managed Agents sessions. Both use the Claude API directly. The developer has print statements around the first and no visibility into the second, and wonders whether one tool can cover both.

OpenTelemetry tracing can. On the Claude API it has the status "Available" for two APIs, the Messages API and Managed Agents, and both cover all models. OpenTelemetry is a vendor-neutral standard: a trace is one request's full record, and a span is a single step, such as a model request or tool use.

The developer sets up SDK tracing, API tracing, or both; with both, a request's SDK and API spans land in one trace. To read one planning thread like a transcript, group its spans by `gen_ai.conversation.id` and sort by start time.